**Q: We already have a spend limit set up outside Terraform. How do I bring it under the Anthropic provider?**

Import it by its ID. The `anthropic_beta_spend_limit` resource in the Anthropic Terraform provider, which represents a cap on metered spend for one scope and period, supports the `terraform import` command. Give the command the resource address followed by the spend limit ID:

```shell
terraform import anthropic_beta_spend_limit.example_beta_spend_limit '<spend_limit_id>'
```

Here `example_beta_spend_limit` is the resource's name in the configuration, and `<spend_limit_id>` is a placeholder for the limit's ID. That ID is the unique tagged identifier of the spend limit, in the form `spl_...`, which the resource also exposes as its read-only `id` attribute. The provider is in public beta, so breaking changes may require configuration updates.